A graduate student forks an old agent demo for a course project and wants to bring every package up to date in one pass. She asks which upgrade is most likely to break things.

ONBOARDING.md in the riv2025-long-horizon-coding-agent-demo repository names `claude-agent-sdk`, the Python package that runs the core agent loop and tool invocation. According to the guide, its version is the most likely cause of breaking changes because the SDK is "still early-stage software". The guide advises checking for breaking API changes before upgrading.

The project lists the requirement as `>=0.1.6` and registers its hooks through the SDK, so that is the package she should check first. Any fixes will be hers to make: the repository, built for the AWS re:Invent 2025 demo, is archived and gets no further updates or bug fixes.